**Once our connector is live, can we see how it's doing?**

*We're about to submit our MCP server to the Claude Connectors Directory. After it's published, is there a separate analytics tool for checking whether it's running well and being used?*

The dashboard you submit from also provides that view. After your MCP server is published in the Claude Connectors Directory, the developer portal at claude.ai/directory/manage shows the server's health and usage. The order is to submit the server there for review and, following publication, return to the same dashboard for that information. Submission is open to anyone on a paid Claude plan, while on Team and Enterprise plans an Owner submits.